**The request diff showed me that something changed. How do I track down the code responsible?**

Try the `--scan` mode of `prefix_diff.py`, the script bundled with the Claude API skill's preserved-thinking migration workflow. It greps a repository for the usual culprits behind preserved-thinking breaks, meaning edits to already-sent content that invalidate later `thinking` blocks on models like Claude Fable 5.1 and Claude Sonnet 5.5.

```
python3 <skill-base-dir>/shared/preserved-thinking-migration/prefix_diff.py --scan
```

Run it from your project directory. The two modes complement each other: the diff works on captured request bodies and shows what changed between them, while the scan works on source code and points at patterns that commonly cause such changes. The script is dependency-free Python 3 and needs no credentials.